A podcast-editing service runs an agent that occasionally needs a producer's go-ahead. The Rust worker treats any quiet moment as the end of the job, so it stops listening while the agent still needs something from it. The bug is breaking on every idle status from Claude Managed Agents.

`SessionStatusIdle` carries a `stop_reason`, and the loop has to inspect it. When `idle.stop_reason.kind()` is `"requires_action"`, keep reading so the loop can go on answering tool calls. Any other kind is the point to print the reason and break. `SessionStatusTerminated` always ends the loop. These are the two arms for the Rust SDK's beta event stream:

```rust
// Event = BetaManagedAgentsStreamSessionEvents
Event::SessionStatusIdle(idle) => {
    if idle.stop_reason.kind() != "requires_action" {
        println!("Stopped: {}", idle.stop_reason.kind());
        break;
    }
}
Event::SessionStatusTerminated(_) => break,
```

They belong in the `match` inside `while let Some(event) = stream.try_next().await?`.